The plan for a music theory app was to let Claude grab a specialist audio package whenever a lesson needed one. Its system prompt says, "Install whatever library you need first." In testing, the installs never succeed.

Retrying won't help, because this is how the code execution tool is built. The tool lets Claude run Bash commands and edit files, and every one of those operations happens in a secure, sandboxed container with no internet access. Claude therefore can't download packages at runtime, and the pre-installed libraries are the only ones available.

The developer should drop the install instruction and tell Claude to solve each task with the libraries already in the container. Lesson data that the code needs can be supplied from the app's side: upload the file through the Files API and reference it in the message with a `container_upload` content block.